A request hook with a long timeout changes how much shutdown time the Kubernetes pod for Claude Code's self-hosted Agent Proxy should get. The rule is the hook's timeout plus 15 seconds, and it applies only when that sum exceeds 30 seconds. A 10-second timeout sums to 25, so the example Deployment's value of 30 needs no change. A 20-second timeout sums to 35, so the value rises to 35. The Deployment field that carries this number is `terminationGracePeriodSeconds`.